**Q: If Claude Haiku 4.5 fits about 150k words in 200K tokens, can I just multiply by five for a 1M-token model?**

Only for models on the older tokenizer, the component that splits text into tokens. Your starting figure is right: the 200K-token context window of Claude Haiku 4.5 is roughly 150k words. Multiplying by five gives 750k words, which is about what models before Claude Opus 4.7 fit in 1M tokens.

The current tokenizer, introduced with Claude Opus 4.7, packs fewer words into the same count. On it, 1M tokens is roughly 555k words, or 2.5M Unicode characters. Simple scaling would overestimate capacity by nearly 200k words. All of these conversions are approximations.